The maintainer of an open-source library has a migration touching many files. Approving every step in Claude Code would take his whole afternoon, yet turning off all the checks feels reckless. He would like something in between.

Anthropic describes Claude Code's auto mode, introduced on March 24, 2026, as exactly that: "a middle path." At one end sit the default permissions, where every file write and bash command asks for approval. At the other end is the `--dangerously-skip-permissions` flag, which bypasses the checks. Anthropic presents auto mode as a safer long-running alternative to that flag, letting users run longer tasks with fewer interruptions while introducing less risk than skipping all permissions. It does this by having a classifier review each tool call before it runs. The maintainer enables it with `claude --enable-auto-mode` and cycles to it with Shift+Tab, ideally in an isolated environment, as Anthropic recommends.